More copies should mean more uptime, reasons a developer at a food delivery service. He runs the software that links Claude to the dispatch tools on two pods in one cluster, two in another, and one spare host. All five connect on day one. Days later, one drops and can't get back in.

A Claude Enterprise MCP tunnel allows 4 tunnel clients at a time, and each pod or host that runs the tunnel stack counts as one. The limit may not show up immediately: above 4, a tunnel client can connect at first and be refused at a later reconnection.

The fix is to scale down to 3 at most, counted across all clusters and hosts. Stopping at 3 and not 4 matters because a change can add one client.